`paused`, a value of the agent's `status.type` on a self-hosted Claude Managed Agents server, has a narrow scope. It covers only what the server has recorded about that agent's own sessions. Some work can continue after the status appears, so follow up by checking which containers or pods are still running.